**Q: Managed Agents and ZDR: eligible? And does self-hosting the sandbox change the answer?**

Claude Managed Agents (beta on the Claude API and Claude Platform on AWS) is not eligible for Zero Data Retention (ZDR). One exception exists: self-hosted Managed Agents under Legacy ZDR. The exception names both conditions, self-hosted and Legacy ZDR, so running workers for a `self_hosted` environment doesn't meet it alone.

Keep in mind how sessions are stored. A Managed Agents session is a stateful resource, and its transcript persists until you delete it. Removing a transcript is a step that you take yourself.